**What is the Business Context Skills - Automations.app plugin, and what does it cover?**

Business Context Skills - Automations.app is a plugin listed in the Claude marketplace. According to its listing, it provides 12 business context skills. The areas they cover are shared business knowledge, KPI (key performance indicator) definitions, account mapping, audience context, currencies, targets, reporting rules, privacy and AI-agent analysis.

Among the skills the listing names are `business-context-account-mapping`, `business-context-agent-brief`, `business-context-audience-segments`, `business-context-conflict-freshness`, `business-context-currency-timezone` and `business-context-intake`. Each of these handles one kind of task, such as mapping accounts to reporting groups or turning business notes into reusable context records.